Dragging a node or drawing a connection, not moving a slider, is how a user gives input in a concept map built with Anthropic's Playground plugin. The picture on screen doubles as the control, so toggles and list controls in the sidebar only supplement it. That difference is what separates a canvas-based playground from the two-panel split of controls and preview, according to the concept-map template of the plugin's playground skill.